**How is the `narrative.md` summary supposed to be produced? I've been treating it like a changelog for my Claude eval rounds.**

It works as a snapshot, so a changelog is the wrong model. After each scored round of an eval hill-climb, `narrative.md` is overwritten wholesale, with the current status table kept above the summary.

To write it, a model reads every round's `vN/change.md` rationale and `vN/summary.json` result, covering all rounds to date. It then writes one short paragraph saying which variant currently wins and why, explained through the harness changes made so far. For example:

> v4 has the best recall, but v3's prompt tightening traded a little recall for precision and nets the higher overall score

The per-round detail stays in the `vN/` directories and the table.